A developer of veterinary practice software has read about roles, document tags and quote extraction, and wonders whether a prompt for Claude Opus 5.6 has to pick one. It doesn't: a long-document prompt on the Claude API can combine them. This physician's-assistant sample makes a pattern to adapt for animals. It opens with a role and task, continues with three indexed `<document>` elements, and closes with the instruction to find quotes and then list diagnostic information.

```xml
You are an AI physician's assistant. Your task is to help doctors diagnose possible patient illnesses.

<documents>
  <document index="1">
    <source>patient_symptoms.txt</source>
    <document_content>
      {{PATIENT_SYMPTOMS}}
    </document_content>
  </document>
  <document index="2">
    <source>patient_records.txt</source>
    <document_content>
      {{PATIENT_RECORDS}}
    </document_content>
  </document>
  <document index="3">
    <source>patient01_appt_history.txt</source>
    <document_content>
      {{PATIENT01_APPOINTMENT_HISTORY}}
    </document_content>
  </document>
</documents>

Find quotes from the patient records and appointment history that are relevant to diagnosing the patient's reported symptoms. Place these in <quotes> tags. Then, based on these quotes, list all information that would help the doctor diagnose the patient's symptoms. Place your diagnostic information in <info> tags.
```